**Where was a Claude Sonnet 4 user supposed to go to keep million-token prompts once the long-context beta ended?**

To Claude Sonnet 4.6 or Claude Opus 4.6. Anthropic named both on March 30, 2026, when it announced that the 1M token context window beta for Claude Sonnet 4.5 and Claude Sonnet 4 would be retired on April 30, 2026. Both targets supported the full 1M token context window at standard pricing with no beta header required.

The announcement also spelled out what staying put meant. After April 30, 2026, the `context-1m-2025-08-07` beta header would have no effect on Claude Sonnet 4.5 or Claude Sonnet 4, and any request exceeding the standard 200k-token context window would return an error.